An IT help channel owner who sees one type of request arrive again and again can record the handling once. Two things are worth writing down: the person who takes that kind of request, and what to do with duplicates. After that, Claude follows the rule for all subsequent requests in the same channel. The owner adds it to channel memory, where Claude Tag keeps its instructions for that channel.